Suppose Claude should use just two tools from a remote Model Context Protocol server, or every tool except one. The first case is an allowlist and the second is a denylist; enabling everything is possible too, as is adjusting settings for a single tool. All four options are available to Messages API requests through Claude Platform's MCP connector, a beta feature.